**Claude won't send my message and mentions a length limit. What's wrong?**

*I attached a few files, typed my question, and got an error about the length limit for the chat.*

Your message is larger than the maximum input length Claude allows. The full error reads: "Your message will exceed the length limit for this chat. Try attaching fewer or smaller files or starting a new conversation." You need to shorten the message before you can send it to Claude. The error text names your first options: remove some of the attachments, use smaller files, or begin a new conversation.